An architecture diagram for a used-furniture marketplace shows each Claude API path that the listing writer calls, with a short data handling label on every arrow. A new arrow covers the step that sizes a seller's description before generation, and its label is blank.

That step is token counting, and its data handling terms apply to one endpoint only: `/v1/messages/count_tokens`, which counts tokens before sending requests. The label has two parts. For HIPAA readiness the endpoint is eligible. For zero data retention it is eligible too, with restrictions that apply to Covered Models. These entries describe the counting path, so other arrows need their own labels.

The matching Python SDK method is `messages.count_tokens`:

```python
import anthropic

client = anthropic.Anthropic()

response = client.messages.count_tokens(
    model="claude-opus-5-6",
    messages=[{"role": "user", "content": "Oak dresser, six drawers, light scratches on top."}],
)

print(response.json())
```

It responds with an `input_tokens` estimate.